**Worked example: uploading and testing a financial ratio skill (Python SDK)**

A custom skill is a package of specialized expertise that you upload to the Claude API to teach Claude your organization's workflows. The Claude Cookbook tutorial "Building custom Skills for Claude", published October 15, 2025, begins with a financial ratio calculator that assesses a company's financial health. The skill computes key ratios, including ROE, P/E and Current Ratio, interprets them with industry context, produces formatted reports, and accepts CSV, JSON or text data.

The skill's files live in `custom_skills/analyzing-financial-statements`, and the tutorial uploads them under the display name "Financial Ratio Analyzer". Its `create_skill` helper is a wrapper around `client.skills.create`, so the core of the upload looks like this:

```python
from anthropic import Anthropic
from anthropic.lib import files_from_dir

client = Anthropic(api_key=API_KEY)
skill = client.skills.create(
    display_name="Financial Ratio Analyzer",
    files=files_from_dir("custom_skills/analyzing-financial-statements"),
)
financial_skill_id = skill.id
print(skill.latest_version_id, skill.created_at)
```

The ID is stored because later Messages requests use it to refer to the skill. Printing `latest_version_id` (the version) and `created_at` confirms that the upload went through.

For the test, the tutorial sends a realistic prompt with sample figures. The income statement shows revenue of $1,000M, EBITDA of $200M and net income of $120M. The balance sheet lists items such as total assets of $2,000M and total debt of $400M, and the market data gives a $50 share price with 100M shares outstanding. The prompt closes by asking for key ratios and analysis. The tutorial's `test_skill` helper, whose model defaults to `claude-sonnet-5-5`, attaches the skill, sends the prompt and returns the response. Only the text blocks are printed:

```python
response = test_skill(client, financial_skill_id, test_prompt)
for content in response.content:
    if content.type == "text":
        print(content.text)
```